To have `claude-sonnet-5-6` open a web page and report on it without writing a tool loop by hand, give a browser driver instance to the Anthropic TypeScript SDK's beta tool runner. The driver class and URL policy (here `MyBrowser` and `examplePolicy`) are written by the developer for `browser_toolset_20260801`, and the developer also closes the instance afterward. The method that creates the runner is `beta.messages.toolRunner`.

```ts
const browser = new MyBrowser(backend, { urlPolicy: examplePolicy(['example.com', 'iana.org']) });
const messages = [{ role: 'user' as const, content: 'Open iana.org and tell me the page heading.' }];
try {
  const runner = new Anthropic().beta.messages.toolRunner({
    model: 'claude-sonnet-5-6',
    max_tokens: 1024,
    tools: [browser],
    messages,
  });
  for await (const message of runner) console.log(message);
} finally {
  await browser.close();
}
```